A Model Context Protocol server that disconnects at will risks being hammered by clients reconnecting too often. To prevent excessive polling on the Streamable HTTP transport, the server can state a waiting period, and clients are obligated (MUST) to honor it. The mechanism is the `retry` field of a server-sent events (SSE) event, which SEP-1699, created on 2025-10-22, says servers SHOULD send. Later protocol changes are not reflected in that Final proposal, so the current MCP specification has the last word.